**Managing an Automox console in plain language through Claude**

Someone who wants to handle devices, patches and policies in Automox by typing ordinary requests needs a link between Claude and their Automox environment. That link is available in the Claude marketplace as a Claude Desktop Extension. Inside the extension is Automox's official server for the Model Context Protocol (MCP), and the marketplace lists it under the name Automox.